**`execute_and_log(session, command)`: full output returned, 200 characters logged**

`execute_and_log(session, command)` is a Python audit example for the Claude API bash tool. After `logging.basicConfig` sets the `INFO` level and a timestamp-plus-message format, the function logs the command, runs it through `session.execute_command` on the application's persistent shell object, logs the first 200 characters of the output, and returns the output in full.

```python
import logging

logging.basicConfig(level=logging.INFO, format="%(asctime)s %(message)s")


def execute_and_log(session, command):
    """Run a command in the session and keep an audit record of it."""
    logging.info("command=%r", command)
    output = session.execute_command(command)
    logging.info("output=%r", output[:200])  # first 200 characters
    return output
```